**Which ID goes first when opening a stream in Python?**

The answer depends on what is being streamed. For a whole Claude Managed Agents (beta) session, the session ID leads the call to `client.beta.sessions.events.stream`. For one thread, the thread ID takes the first position and the session ID moves to a keyword argument. The preview opt-in, `event_deltas=["agent.message"]`, is written the same way in either call. The thread version looks like this:

```python
with client.beta.sessions.threads.events.stream(
    child_thread.id,
    session_id=session.id,
    event_deltas=["agent.message"],
) as stream:
    for event in stream:
        print(event.type)
```